`amazon-bedrock-invocationMetrics` frames are skipped in Bedrock streams by the `anthropic` Python SDK 1.x, and the effect of upgrading depends on what the code did with them. Code that filtered these frames out has nothing left to filter and can be deleted. Code that consumed the invocation metrics loses them on 1.x. The SDK asks users in that second group to open an issue.